**Q: I've been treating Dynamic Client Registration as the preferred OAuth method for MCP servers. Still the case?**

Not as of MCP spec 2025-11-25, which demoted Dynamic Client Registration (DCR) to MAY. The auth reference in Anthropic's `build-mcp-server` skill calls it a backward-compatibility fallback, to be implemented if you need to support hosts that haven't moved to CIMD (Client ID Metadata Document) yet.

Under DCR, the MCP host discovers your `registration_endpoint`, POSTs its metadata to register itself as a client, receives a `client_id`, and then runs the auth-code flow. The server's responsibilities match those under CIMD with one change: instead of fetching the `client_id` as a URL, you run a registration endpoint that stores client records.